Dmitri is writing type definitions for an admin service and needs to know the outer shape of what the Claude API sends back when asked which workspaces a federation rule is enabled in. He first assumed a bare list.

The List Federation Rule Workspaces endpoint, `GET /v1/organizations/federation_rules/{federation_rule_id}/workspaces`, returns an object with two fields. `data` is an array of `FederationRuleWorkspace` objects. `next_page` is typed as string or null, an opaque cursor that is null when there are no more results. For this endpoint `next_page` is always `null`, since all workspace enablements come in a single response. Dmitri's parser should read the entries from `data`, declare `next_page` as a nullable string, and skip any follow-up request.